**Q: Writing an infrastructure module for Claude Tag workspaces with create and destroy steps. What do I map them to?**

Destroy has nothing to map to: no endpoint in the Claude Tag API removes a Slack workspace.

Create is indirect. A workspace is normally set up (given a Claude Tag settings record) when an organization owner connects it in claude.ai. If you own a workspace that isn't set up yet, two events set it up:

- Claude is used in it for the first time.
- You send your first Set Up Slack Channel request for a channel in it.

Set Up Slack Channel is the only endpoint with that effect, so your create step has to go through a channel. The API is in beta and open to Claude Enterprise organizations only.